A marketing agency has a campaign-drafting tool on the Claude API. Its staff also chat in claude.ai on company seats, and a few freelancers use personal subscriptions. The developer is building one report of Anthropic staff views and expects all three groups to appear.

Only the tool's Claude API traffic can appear. Access Transparency, which records human views of covered content as `anthropic_access` events on the Compliance API Activity Feed, does not cover Claude for Enterprise (claude.ai seats) or Claude for Work. The consumer plans Claude Free, Pro, Max and Ultra are not eligible.

This holds even when a Claude Enterprise organization attaches a customer-managed encryption key: Access Transparency turns on for the whole organization but doesn't cover content in claude.ai. The report should state that seat chats and freelancer plans fall outside its scope.